**My `SessionEnd` hooks get cut off on our Claude Code self-hosted runner. Something seems to kill the process after a few seconds.**

That is likely the stop grace period. After a session ends, the runner waits for the Claude process to exit cleanly and force-kills it when the wait runs out, which by default is 5 seconds. Raise `--session-stop-grace-sec <n>` when the child process's own `SessionEnd` hooks need more time:

```bash
claude self-hosted-runner --session-stop-grace-sec 30
```

If you configure it through the environment, `SELF_HOSTED_RUNNER_SESSION_STOP_GRACE_MS` takes milliseconds, so 30 seconds is `30000`. When both are set, the flag takes precedence. The runner is the process that executes cloud sessions on your hosts in self-hosted environments, which are in public beta on Team and Enterprise plans.